**Q: I'm fairly new to this. My Managed Agents session on Amazon Bedrock uses an S3 resource, my send came back successful, and then it turned out the sandbox never started. Should I just send my message again?**

No, leave it. In the beta Managed Agents API on Amazon Bedrock, when a session has an `s3_mount` or `s3_object` resource, a Send Events request (`POST /anthropic/v1/sessions/{session_id}/events`) does not wait for the sandbox. The request succeeds even when the sandbox fails to start, so a successful response in such a session does not show that the sandbox is running.

Your message is not lost. Messages that the session accepted are kept if the sandbox does not start, which is why you should not send them a second time.